# Questions on Governance Records in the AI-Native SDLC Playbook

These answers reflect Anthropic's "The AI-native SDLC playbook" by Louis Claxton, dated August 21, 2026.

**When is policy checked during design?**
It is checked while the spec is being written. The organization's skills, which hold its policies in a form Claude applies, act as constraints on `spec.md`, the requirements and design document. Live policy is read then, and is not left to be discovered in a review weeks later.

**What evidence does the Design stage leave?**
Version control logs the spec itself, the prompt that generated it and the versions of the skills in force.

**Who is accountable for the spec?**
The product owner signs it off and routes any concerns Claude flagged to the named policy owners.

**Do markdown records replace the tools that auditors already know?**
The playbook says the AI-native process must fit around what exists. It lists Jira work items, requirements tools with built-in regulatory traceability, Figma designs and change boards as examples. Its reasoning is that regulators and auditors already accept such systems and other teams depend on them.

**How is confusion between two records avoided?**
For each artifact, one system is named the source of truth and the rest keep a copy or link. The choice is made per artifact, so it need not be uniform.

**What is the least a team should do?**
The minimum is linkage. Each markdown artifact notes the ID of its legacy record, and each legacy record contains the markdown file's commit SHA. The playbook considers this a good starting point during a transition, while accepting that it leaves two sources of truth.